When an uploaded skill or plugin shows a caution banner that must be acknowledged before continuing, Claude was unable to verify it fully, and its origin may make it risky. The item can still be used, though it deserves careful review and should come from someone you trust. Skill and plugin scanning on Claude Enterprise plans calls this result warn. A scanned item that installs as usual with no additional message turned up nothing concerning, and that result is called pass.